# How to Verify Your Phone Number for a New Claude Account

Follow these steps when you first create a Claude account and are asked for a phone number.

1. **Pick a number that qualifies.** It has to be from a supported location, one of the places where Claude is offered, and it has to receive text messages. VoIP numbers, Google Voice, phone numbers created using apps, landlines and any other number that can't get texts are not accepted.

2. **Enter the number.** A verification code is sent to it by text message.

3. **Give the message time.** Delivery may take a few minutes. Once more than five minutes have gone by with no text, click "Try again." This resets the modal, the verification window, so that you can type your phone number again. Check that the number is correct as you reenter it.

4. **Type the newest code.** Verification codes are temporary. If you have received more than one text, use the code from the most recent one.

5. **Click "Verify code."** With the code in the box, this button completes verification and account creation, and you can begin chatting with Claude.

**If the code is rejected:** use "Try again" to restart verification and get a fresh code, then enter it as soon as it arrives. "Try again" therefore covers two situations during Claude sign-up: a code that hasn't come after five minutes, and a code that came but doesn't work.